A missing file should cause a Claude Code hook to skip its check gracefully, since a bare `cat "$file_path"` fails when the path does not exist. The fix is to test `[ ! -f "$file_path" ]` on the value taken from `.tool_input.file_path`, send an explanatory JSON object to stderr, and exit with code 0:

```bash
if [ ! -f "$file_path" ]; then
  echo '{"continue": true, "systemMessage": "File not found, skipping check"}' >&2
  exit 0
fi
```

In `references/advanced.md`, the plugin-dev plugin's hook-development skill labels the failure Uncaught Exceptions and the remedy Proper Error Handling.